The Claude API Rust SDK (the beta `anthropic` crate) ships without two helpers: a tool runner and MCP helpers. With no tool runner to drive tool use, the developer writes the manual tool-use loop. With no MCP helpers, there are two ways to work with an MCP server: use the MCP connector, or declare that server's tools as the application's own tools.